**Q: What does the SEO Optimize Listing for Etsy plugin connect to?**

It ships with one connector, named Makebox, which connects to `mcp.makebox.ai`. The connector appears under "What's included" on the plugin's page in the Claude marketplace, alongside the plugin's five skills. MakeBox also comes up in one of those skills: `write-title-and-tags`, which writes or improves an Etsy listing title and its 13 tags, uses MakeBox keyword data when the seller is signed in, and it shows where each keyword came from.